# What an administrator provides in Claude Desktop on 3P

Claude Desktop on third-party (3P) can be extended in three ways: MCP connectors, skills, and plugins. The administrator makes two separate decisions about them. One is what the organization hands to its users, and the other is what users may add on their own.

## Connectors

A connector reaches users through a managed MCP server, meaning a server that the administrator configures for the organization. Giving users a connector involves three tasks:

1. Add the managed MCP server.
2. Set up its sign-in.
3. Allow MCP Apps.

## Plugins and skills

Plugins and skills are distributed through a plugin marketplace. The marketplace can live in git, or it can be served over HTTPS. Some organizations have neither a git server nor a file host. For them, the alternative is to deploy plugins from a directory on each device.

## Precedence

Extensions can therefore come from three origins, and Claude Desktop on 3P ranks them in a fixed order:

| Rank | Origin |
| - | - |
| 1 | Managed MCP servers |
| 2 | The organization's plugins |
| 3 | Whatever users add |

A managed MCP server wins over the organization's own plugins. Managed servers and organization plugins both win over user additions.

## Check your understanding

*An organization has no git server but does have a file host. Must it copy plugins onto every device?* No. It can set up a marketplace over HTTPS. The per-device directory is meant for organizations that lack a git server and a file host.

*Can something a user adds outrank a plugin that the organization distributes?* No. User additions rank last.